During code review on a drone-photography booking service, a newcomer flags what looks like a typo. One Go struct field explains itself to Claude inside the same tag as its other settings, while the neighbouring field has an extra tag that holds only a sentence.

Both spellings are valid. The code defines a tool for the Go SDK's tool runner, the beta helper that executes tools when Claude calls them and builds each tool's JSON schema from struct tags. A parameter description can sit inline as `description=...` within the `jsonschema:` tag, or in a separate `jsonschema_description:"..."` tag:

```go
type GetWeatherInput struct {
	Location string `json:"location" jsonschema:"required" jsonschema_description:"The city and state, for example, San Francisco, CA"`
	Unit     string `json:"unit,omitempty" jsonschema:"enum=celsius,enum=fahrenheit,description=Temperature unit"`
}
```

`Location` uses the separate tag, leaving only `required` in its `jsonschema:` tag, and `Unit` uses the inline form.